Hiring has been fast at a game studio, and the office's technical lead, Sven, is giving new programmers access to a shared area on the Claude platform. Partway through the batch, his requests begin failing with status 400.

The error code in the response is `workspace_member_limit_exceeded`. The Claude platform Workspaces API returns it when the workspace has reached the member limit that Anthropic set for it. The limit comes from Anthropic and applies to that particular workspace. The details object, `WorkspaceMemberLimitExceededErrorDetails`, holds nothing beyond the code:

```json
{ "error_code": "workspace_member_limit_exceeded" }
```

Sven's script can check for this exact string and report that the workspace is full. To see who currently belongs to it, he can call GET `/v1/organizations/workspaces/{workspace_id}/members`.